**Q: A coworker sent me the Claude Fable 5.1 and Mythos 5.1 write-up, but I asked about Claude Mythos 5.2. Is it the same thing, or is there something else I should be reading?**

Version 5.2 has a different document. Claude Mythos 5.2 is described together with Claude Fable 5.2 in the Claude Fable 5.2 and Mythos 5.2 System Card, a system card being Anthropic's detailed documentation of its models. Open it here:

https://www.anthropic.com/document/claude-fable-5-2-mythos-5-2-system-card

That single card serves both 5.2 models, so a reader looking for Claude Fable 5.2 ends up at the same address. Watch the path if you type it by hand: unlike the 5.1 link, this one contains `/document/`.